**The "Model Context Protocol" module**

"Model Context Protocol" is the module of "Building with the Claude API," a Claude Academy course, that teaches MCP, the protocol's short name. Its ten lessons are Introducing MCP, MCP clients, Project setup, Defining tools with MCP, The server inspector, Implementing a client, Defining resources, Accessing resources, Defining prompts, and Prompts in the client. A quiz on Model Context Protocol closes the module.